Lena's hook posts a note back into its own Claude Code session, which bypasses permission prompts. On her Linux desktop it arrives, but in a container where Claude Code runs as process ID 1 it is held.

With no `crossSessionInbound` value applying, Claude Code's cross-session messaging delivers inbox socket messages that it verifies came from the session's own child processes. On Linux, including inside WSL 2, process evidence works even after the child has exited. On macOS it works only while the posting process is still running. Native Windows and containers where Claude Code is process ID 1 have none.

Where the evidence is missing, Claude Code verifies a child that opened its connection with the auth line, with `<token>` set to the value of `CLAUDE_CODE_MESSAGING_TOKEN`:

```json
{"type":"auth","token":"<token>"}
```

On native Windows, that token is the only method. Lena adds the line.